**Wrong profile or wrong app credential in linked billing**

Imagine an organization with two OAuth apps and a customer who linked through only the first. A Claude API request billed to that customer but sent as the second app's service account is refused. Billing in the Claude Platform OAuth linked billing beta requires the linked user profile, plus either the first app's operator service account or the access token of that connection. Creating a new connection isn't the remedy for a request mistake, and changing the request is. Such mistakes surface as 403 `user_profile_billing_not_authorized`, and they are the first of its causes to rule out.